**`VideoCanvasManager::SubscribeToSelf()`**

`SubscribeToSelf()` displays the local user's own video in the Zoom plugin's Windows Video SDK example. It reaches the local user through `m_sdk->getSessionInfo()` and then `session->getMyself()`, and returns at once if either result is null. A self video window is created only when none exists yet. After subscribing the user's canvas to that window with `subscribeWithView`, the method calls `UpdateLayout()`.

```cpp
IZoomVideoSDKSession* session = m_sdk->getSessionInfo();
if (!session) return;

IZoomVideoSDKUser* myself = session->getMyself();
if (!myself) return;

// Create window for self video
if (!m_selfVideoWindow) {
    m_selfVideoWindow = CreateVideoWindow();
}
```